Claude's in-line visualizations, announced on March 12, 2026, were presented by Anthropic as part of a broader set of recent improvements to Claude's responses. Earlier in 2026, Claude had begun using purpose-designed formats for some topics: recipes appear with ingredients and steps, and Claude provides a visual when asked for the weather. Anthropic also noted that users can interact directly with apps like Figma, Canva and Slack within their discussions.